The sole developer at a pottery studio was about to paste a replacement credential into a text editor on the server, without knowing which permissions the file should get.

Her server runs an MCP tunnel for Claude Enterprise on Docker Compose. The connect token belongs in `data/connect-token` in the deployment directory, with mode `0400` and owner and group `65532`. From that directory, she runs:

```bash
(
  sudo -v && printf 'Connect token: ' && read -rs TOKEN; echo
  [ -n "$TOKEN" ] && printf %s "$TOKEN" |
    sudo install -m 0400 -o 65532 -g 65532 /dev/stdin data/connect-token &&
    sudo ls -l data/connect-token
)
```

The closing `ls -l` is the confirmation: the listing should show the current time and a size above zero. She then recreates the `tunnel-client` service to put the token into use.